Claude for Nonprofits is an Anthropic offering that launched in December 2025, the December before Anthropic announced the Claude for Nonprofits plugin on October 26, 2026. At launch it included discounts of up to 75%, connectors for Blackbaud, Candid, and Benevity, and a free AI Fluency course that Anthropic built with GivingTuesday.